`output_config.format` is the setting that configures structured outputs on the Claude API: `format` sits inside `output_config`. Structured outputs enforce a schema on the output. The feature also involves a grammar that is compiled and cached, so grammar compilation and caching are part of how structured outputs work.